A drone-photography flight planner saves Claude Opus 5's replies through an allow-list of block types that someone wrote on day one. Nothing is ever logged as dropped, yet now and then a turn breaks right after a tool result goes back.

The list is missing a type. When part of the reasoning is redacted for safety, the Claude API can return a `redacted_thinking` block. It holds encrypted data, has no text, and must be sent back like any thinking block. Code that retains only type `thinking` discards it without warning, and that breaks the turn. In Python, with blocks as dictionaries:

```python
# Loses redacted blocks silently
KEEP = {"thinking", "text", "tool_use"}

# Keeps both kinds of thinking
KEEP = {"thinking", "redacted_thinking", "text", "tool_use"}
```

A safer fix removes the allow-list altogether and adds the response's `content` to `messages` unchanged, as one assistant message.